**Keeping a Claude Code background session alive when idle**

A background session that should outlast idle periods can be protected in Claude Code as of release 2.1.147. Such a session is also restarted in place when a Claude Code update needs applying. The protection has a limit: memory pressure can still shed the session, though non-pinned sessions go first. The way to get this treatment is to pin the session by pressing `Ctrl+T` in `claude agents`.